A pottery teacher, Luis, gets an email from someone asking for money back on a class. PayPal shows no payment under that email address. He asks why it should matter whether the warning about this sits in the middle of the drafted reply or at the end.

The gotchas file for the ticket-deflector skill, in Anthropic's small-business plugin, gives the reason through a concrete case. If PayPal has no matching transaction and the draft says "your refund of USD 64.00 is being processed," the owner will send the customer a false claim. For that reason, the file says data gaps, meaning missing information, must be visible at the point where they affect the message. In Luis's case, the skill has Claude place a bracketed note in the affected sentence, stating that no PayPal transaction was found and that the order ID should be verified before sending.